An intern reorganizes a repository and renames a folder that holds a plugin, but the marketplace entry still points at the old location. In the same change, a stray shell character ends up in one of the fields that say where a plugin comes from.

The `validate-plugins` GitHub action in `anthropics/claude-plugins-community` catches each slip with an invariant, one of its numbered policy rules. Invariant I8 requires a vendored `source` path to exist and to contain `.claude-plugin/plugin.json`. Invariant I9 requires that all string fields under `source` contain no shell metacharacters. The intern updates the path to the renamed folder, confirms that `.claude-plugin/plugin.json` is inside it, and removes the stray character.

I8 is a warning by default, as the `warn-invariants` input defaults to `"I1 I3 I5 I8"`. I9 is not on that list.